**If I set `disableAllHooks` in my user settings, does that beat every project-level settings file in Claude Code?**

Not every one. Claude Code 2.1.353 changed three user settings so that they win over a project's `.claude/settings.json`:

- `disableAllHooks`
- `disableSkillShellExecution`
- `"skipWebFetchPreflight": false`

They do not win over `settings.local.json`. So your user-level `disableAllHooks` takes precedence over what a project puts in `.claude/settings.json`, but it doesn't take precedence over `settings.local.json`. For the third item, the rule is stated for the value `false` of `skipWebFetchPreflight`.